To improve support interactions with customers, a developer can build a chatbot on Claude that is intelligent and aware of context. Anthropic treats this as one of the common use cases for Claude Platform and gives it an in-depth production guide of its own, titled customer support agent.